# How to add a gateway deployment to the Claude Code `/model` picker

These steps make one gateway-routed Opus deployment selectable in `/model`, the Claude Code command for changing models.

**1. Export the variables.**

```bash
export ANTHROPIC_CUSTOM_MODEL_OPTION="my-gateway/claude-opus-5-5"
export ANTHROPIC_CUSTOM_MODEL_OPTION_NAME="Opus via Gateway"
export ANTHROPIC_CUSTOM_MODEL_OPTION_DESCRIPTION="Custom deployment routed through the internal LLM gateway"
```

The first variable holds the model ID. The name and the description are optional. Leave out the name and the entry shows the model's name when Claude Code recognizes the ID, or the model ID when it doesn't. Leave out the description and the entry reads `Custom model (<model-id>)`.

**2. Launch or restart.** Claude Code reads environment variables at startup. Run the exports before `claude`, and restart any session that was already open.

**3. Update the allowlist if there is one.** When the `availableModels` setting is in use, add the custom ID to it. Without that, Claude Code filters the entry out of the picker and rejects a `--model` selection of it, as it does for any excluded model. Take extra care with an ID like `my-gateway/claude-opus-5-5`: because it embeds a family name, it counts as a specific entry for that family and disables the family's wildcard. List the versions that should remain selectable as well.

**4. Select the entry and verify.** Choose it in `/model`, then run `/status`, which shows the current model along with your account information. A status line, if you have configured one, also shows the model in use.